# Support reply: our Helm release isn't called `mcp-tunnel`

> We run a Claude Enterprise MCP tunnel with Helm under the install name `edge-tunnel`, using our own certificate authority (CA). A fix told us to run setup again. How do the commands translate?

The repair commands assume the name `mcp-tunnel` and the file `values.yaml` unless a step says otherwise. With another install name, you substitute yours in every step and command, including those on linked pages. Your history check therefore reads:

```bash
helm history edge-tunnel -n edge-tunnel
```

What you do next depends on which of three situations you are in.

1. **The history shows only a failed revision 1.** The first install failed, and this is the one case that calls for uninstalling. Run the command below, then install the chart again.

   ```bash
   helm uninstall edge-tunnel -n edge-tunnel
   ```

2. **An upgrade failed.** Don't uninstall. Run the identical `helm upgrade` a second time.
3. **Neither failed.** Keep the release and apply the change. Because you bring your own CA, add `--set setup.force=true` after `-f values.yaml` so that setup runs.

In all three, keep the Secret that default installs call `mcp-tunnel`, since it can hold a CA already on the tunnel.

If setup needs a token and has no valid one, switch to the procedure for running setup with a new token. After setup passes, finish the fix that it interrupted.

Colleagues on Argo CD or `kubectl apply` (Kustomize included) use the Helm instructions wherever their tool has none, and those on Docker Compose run commands in the install's deployment directory. A research preview tunnel must be on release 3.0.0 or later for these steps.